**The subprocess environment scrub and GitHub tokens**

Claude Code's subprocess environment scrub (`CLAUDE_CODE_SUBPROCESS_ENV_SCRUB=1`) removes credentials from subprocess environments, but it leaves four GitHub variables alone: `GITHUB_TOKEN`, `GH_TOKEN`, `GH_ENTERPRISE_TOKEN`, and `GITHUB_ENTERPRISE_TOKEN`. The exemption keeps `gh` and scripts that call the GitHub API working. Since `GITHUB_TOKEN` stays readable, give a GitHub Actions job only the narrowest `permissions` it needs. A `deny` entry under `sandbox.credentials` removes a GitHub token from the environment that sandboxed Bash commands start with.